# Worked example: planning a log-summary mod for Claude Code 2.1.333

Suppose a developer is designing a mod, which is extension code belonging to a Claude Code plugin. It gives Claude a tool that summarizes a build log, and it offers a button that asks Claude to look at the summary.

**Registering the tool.** The developer registers it with `$.tool.register`. Version 2.1.333 added traits for such tools: read-only, concurrency-safe, destructive, runs code, a search hint, a when-to-use line and a display title. This tool only reads a log, so the developer marks it read-only and writes a when-to-use line and a display title.

**Producing the summary.** The mod needs a JSON reply from the model, so it calls `$.model.complete` with `schema`. The `thinking` option is available for extended thinking, and the result names the model that answered. To read the completion piece by piece as it is written, the mod would call `$.model.stream`.

**Answering the tool call.** In its `tool.run` answer, the mod uses `content` to give Claude text and image blocks. If the summary is the last thing needed, `isEnd` ends the turn after the call.

**Handling the button.** A press leads the mod to call `$.prompt.submit`. With `consent` on that call and `next.origin.isByPerson`, both added in 2.1.333, a prompt sent in answer to the user's press, typed command or answer counts as a turn the user started. If Claude is already working, `wait: false` brings the prompt into the running turn at its next step, without waiting for the turn to end.